**Briefing: the appendix of "Scaling agentic coding across your organization"**

Chapter 08 of Anthropic's guide "Scaling agentic coding across your organization" is an appendix that holds two examples. The first is a model layout for a project-level CLAUDE.md file. The second is a worked example of test-driven development with Claude Code, built around a user authentication system.

*The CLAUDE.md example.* This Markdown file records information and rules for a single project, here a sample one titled "Project Feline - Cloud Task Scheduler". Four headings divide its content: Development Environment, Claude Code Guidelines, Architecture Notes and Current Sprint Focus.

*The test-driven development example.* In test-driven development the tests are written before the code that they check. Step 1 of the walkthrough defines requirements by asking Claude Code for tests, using this terminal command as the guide prints it:

```
claude-code --task "Create comprehensive tests for a user authentication system with registration, login, password reset, and JWT token management"
```

The response shown in the guide is one Python file for the pytest framework, `tests/test_auth_system.py`. Its tests sit in a class named `TestUserAuthentication`, and comments split them into four groups: registration, login, JWT tokens and password reset. These groups match the four features named in the request.

Step 2 is to run those tests. They are supposed to fail at this stage, because the implementation they import does not exist yet.